**Q: In a Claude Code `plugin.json`, do components always have to point at files, or can I write some of them directly in the manifest?**

Some can be written directly. Every component key accepts a path relative to the plugin root, and a few accept more:

- `hooks`, `mcpServers`, `lspServers`, and `experimental.monitors` also take inline configuration.
- `commands` also takes an object map keyed by command name.
- `mcpServers` additionally takes MCP bundle paths and URLs, such as `"./bundle.mcpb"`.

This manifest fragment combines a plain path, an object map, and a bundle path:

```json
{
  "outputStyles": "./styles/",
  "commands": {
    "about": { "content": "Explain what this plugin provides." }
  },
  "mcpServers": "./bundle.mcpb"
}
```

Keys such as `agents`, `skills`, `outputStyles`, `workflows`, and `experimental.themes` are path-only.